**`Extra inputs are not permitted` on Amazon Bedrock**

On Amazon Bedrock, `Extra inputs are not permitted` is the 400 error returned when a per-message effort change (a beta `system` message carrying `output_config.effort`) goes to a model without support for it, such as Claude Fable 5. Claude Opus 5 returns it on Amazon Bedrock too. The message takes the place of `output_config.effort requires a model that supports per-turn effort; this model does not`, which unsupported models return elsewhere.